**Separating cost by pricing tier or inference mode**

Comparing `fast` with `standard` inference spend, or the `0-200k` context-window pricing tier with the `200k-1M` tier, is possible in the Claude API's legacy Get Cost Over Time report for Claude Enterprise organizations holding a `read:analytics` key. Side-by-side values come from grouping, with `group_by[]=speed` for modes and `group_by[]=context_window` for tiers. Keeping only a chosen mode or tier is done by filtering, through `speeds[]` and `context_windows[]` respectively.

```
GET /v1/organizations/analytics/cost_report?starting_at=2026-03-01T00:00:00Z&speeds[]=standard&group_by[]=context_window
```